**Finding out why Claude Desktop on 3P refused a Linux managed file**

To learn why managed settings were rejected on Linux, or which configuration key failed schema validation, look in the app's logs directory. That directory is `~/.config/Claude-3p/logs/` when Claude Desktop is already running in third-party (3P) mode, and `~/.config/Claude/logs/` otherwise. Use `managed-settings.json` as the search term to locate the reason for a rejection. Both kinds of message are written to the file named `main.log`.